**My signed Activity Feed request on Claude Platform on AWS works until I add `activity_types[]=anthropic_access`. Then the signature stops matching. What am I doing wrong?**

The square brackets are the problem. They have to stay percent-encoded in the query string, or the signature made with your AWS credentials won't match. Write the filter this way:

```
/v1/compliance/activities?activity_types%5B%5D=anthropic_access
```

That filter is optional. Its job is to narrow the Compliance API Activity Feed to Access Transparency events only, meaning the `anthropic_access` records of someone at Anthropic viewing your data. The rest of the request stays as it was: an HTTPS `GET` to `aws-external-anthropic.{region}.api.aws` with the `anthropic-version: 2023-06-01` header.